**Remove Slack Channel: 404 and 400 responses**

Remove Slack Channel is the Claude Tag request in Anthropic's beta API that removes a Slack channel from Claude Tag:

```
DELETE /v1/organizations/claude_tag/slack_channels/{id}
```

As soon as the request returns, the channel's identifier returns 404, and a repeated removal therefore returns 404 too. Two kinds of channel cannot be removed this way and return 400: a group direct message, and a channel that holds configuration this API does not manage.